An agent that maintains a game studio's localization files finished a run, yet the developer can't find the translated output. She also suspects that the run changed the glossary notes the agent keeps in memory.

Both checks happen in one place for Claude Managed Agents (beta on the Claude API and Claude Platform on AWS): the **Resources** tab of the Inspector, a side panel in the Claude Console's session viewer. Developers and Admins reach it by opening a session at `platform.claude.com/sessions`.

The tab shows mounted files, repositories and memory stores at their container paths. For each memory store, it includes the memories held there and the changes that this session made, which settles the glossary question. It also lists the files the agent wrote to `/mnt/session/outputs`, so she can see whether the translations landed there, and the skills attached to the session's agents.